A data engineer's Model Context Protocol (MCP) client asks a reporting server over and over whether an overnight export has finished. Nearly every answer is no, and the loop wastes resources. He would rather have the server announce completion.

Server-initiated events is the item on the MCP roadmap (last updated 2026-11-16) that addresses this. Owned by the Tasks & Events Working Group, it covers channels and subscriptions for push delivery, including webhooks. As MCP takes on asynchronous workloads through Tasks and other events, the maintainers want extensions that let servers tell clients when work has finished, without relying purely on expensive client-side polling. This is planned work, not a firm commitment, and it may be delivered differently or deferred. To follow or shape it, he should take his export use case to the Tasks & Events Working Group.